**Q: If a Claude Tag API read with inherited values says `enabled: true` for a channel shared across our Grid workspaces, that guarantees Claude is on there, right?**

No, it doesn't guarantee that. In the beta Claude Tag API for Claude Enterprise organizations, a read with `include_inherited` set to `true` does report an `enabled: true` that the channel inherits from the same channel under another workspace of its Slack Enterprise Grid. However, in channels shared across workspaces, Claude might go by your organization's Slack defaults alone. No API response reveals when that is happening. For such a channel, compare the value with your Slack defaults, which an organization owner changes in claude.ai and not through the API.